The "deliveries-as-code" loop, which began at ABC Legal's sister company Docketly, uses four agents to tune delivery routing rules stored as YAML files in git. The first posts a weekly verdict to Slack. The Harvester turns people's reactions into labels. The Tuner opens a pull request on the YAML. A fourth agent pushes the merged config to the production database, and it executes only what a human has already reviewed and approved. Anthropic's August 17, 2026 Claude Managed Agents story notes that this review is the only manual step in the loop.